**Blocking an action when a hook callback fails (TypeScript Agent SDK)**

To have the action blocked if a hook callback fails, a TypeScript Agent SDK app sets the value `"block"` in the object that holds its callbacks. The only other accepted value is `"continue"`, and the setting can also be omitted. That object is a `HookCallbackMatcher`, and the setting is its `onFailure` field.

```typescript
function blockOnFailure(check: HookCallback): HookCallbackMatcher {
  return { hooks: [check], onFailure: "block" };
}
```